**Parsing a response of members' instructions**

A parser for members' saved instructions reads JSON like this, where identity is nested under `user` and the address field is `email_address`:

```json
{
  "data": [
    {
      "user": {
        "id": "user_01WxYzAbCdEfGhJkMnPqRsTu",
        "email_address": "priya@example.com"
      },
      "conversation_preferences": "Keep answers brief and cite sources.",
      "cowork_global_instructions": null
    }
  ],
  "has_more": false,
  "next_page": null
}
```

Such a body comes from the Claude Compliance API user preferences endpoint (beta, Claude Enterprise organizations only, scope `read:compliance_user_data`). This cURL command requests it:

```bash
curl --fail-with-body -sS \
  "https://api.anthropic.com/v1/compliance/organizations/91012d09-e48b-438e-a489-1bebfd8fa6f9/user_preferences" \
  -H "x-api-key: $ANTHROPIC_COMPLIANCE_ACCESS_KEY" \
  -H "anthropic-version: 2026-10-21"
```